A dialysis provider has decided where its safeguarded Claude procurement assistant will run. Still unplaced on the architecture diagram is the nursing-handoff summarizer, which handles protected health information (PHI) under a Business Associate Agreement (BAA) with Anthropic.

When a company with a BAA adopts Enterprise Frontier Safeguards (EFS), a beta feature on Claude Platform, the home for PHI depends on Legacy Zero Data Retention (ZDR). If the BAA coverage relies on Legacy ZDR, the summarizer runs in the Legacy ZDR workspace, in an organization without the no-PHI record (Anthropic's record that an organization doesn't process PHI). If the coverage doesn't rely on it, or the company has no Legacy ZDR, the summarizer runs in a separate organization with HIPAA readiness turned on.

The developer checks what the BAA covers in the HIPAA Implementation Guide at trust.anthropic.com/resources.